**A Python back end and a TypeScript tool reading the same runs**

A team that uses Claude Managed Agents (beta) from both Python and TypeScript can share one vocabulary, since method names under `client.beta.*` are the same in the two SDKs. Looking up the runs of deployments calls for attention to spelling. Both languages can list runs and retrieve one, and neither has a method on this resource that writes. Python code reaches it through `client.beta.deployment_runs`, while TypeScript code uses the camel-case `client.beta.deploymentRuns`.